**The limits of a trademark triage: scope of `/ip-legal:clearance`**

The ip-legal plugin in Anthropic's claude-for-legal repository includes `clearance`, a skill that has Claude run a first-pass check on a proposed trademark and produce a list of flags. The skill spells out several things it will not do.

The first limit concerns the result itself. The skill never concludes that a mark is clear, under any circumstances, and it describes this rule as "The loudest guardrail in the plugin."

A second limit concerns searching. The triage does not stand in for any of six kinds of professional work: a TESS search, a state-registry search, a common-law search, an international search, a watch-service check or a design-mark search.

Filing is the third. The skill does not file a trademark application, which it regards as an attorney task. Its role is confined to informing the decision about whether to file.

Two areas of legal analysis receive only a flag. Trade dress, trademark dilution and famous-mark claims get a preliminary flag and no evaluation, and the skill notes that dilution under the TDRA requires a fame analysis that it does not attempt. Foreign local-law bars are handled in a similar way. When a foreign jurisdiction is in scope, the skill flags that foreign analysis is required and leaves the bars themselves unaddressed. The examples it gives are phonetic similarity standards in Japan and translation-of-foreign-equivalents in the EU.